**Does `recipients` in the self-hosted Claude Managed Agents mail settings behave like BCC? And can I send pause notices to one person and daily findings to another?**

No on both counts. The `recipients` list in the `mail` settings is a single audience: each risk detection email, whether it reports a paused agent or new high-risk sessions from a daily check, goes to all of the addresses in it. The addresses aren't hidden, so each recipient sees the others.

```yaml
mail:
  recipients:
    - alerts@example.com
    - user@example.com
```

With this list, both addresses receive every alert, and each can see that the other got it too. Write each address without a display name.